**What happens to running scripts when Anthropic's safety check ends a turn?**

The server ends them. In a Claude Managed Agents session (beta) with async tools, a `session.error` event that ends the turn because of a safety check by Anthropic doesn't count as a stop. After most stops the agent's scripts remain open, but at this error the thread's scripts are ended and their calls are closed, including calls that wait on you.

Each closed call gets a result with `is_error` set to `true`: `user.custom_tool_result` for a custom tool, `agent.mcp_tool_result` for an MCP tool, or `agent.tool_result` for a built-in tool. A refusal is handled differently. It is a stop: new calls fail, and on the primary thread your next message leaves scripts open.